Ten thousand PERSON entities are too many to deduplicate in a single Claude prompt. Groups of 50–100 are manageable, and at that size the Claude Cookbook knowledge graph guide's entity resolution prompt for `claude-sonnet-5-5` needs no edits. To form the groups, first sort candidates using inexpensive clues: a shared surname, tokens in common, or similar embeddings. Claude then decides which names refer to the same entity within each group only. This pre-grouping technique is called blocking.